**An HTML summary page for an estimate or a 1099 run**

A house-style HTML page can summarize tax prep at a glance: a not-tax-advice line first, the deadline at the top, a lead stat tile holding either the estimated payment or the number of 1099s, a table of assumptions, and one pill-marked row for every missing W-9. This page, called the visual artifact, is what the tax-season-organizer skill in Anthropic's small-business plugin produces by default. It does not reshape the accountant documents, whose structure stays as `reference/output-formats.md` lays it out.